If a Claude Managed Agents agent launches a workflow run (beta) that you didn't approve, or you want any run halted, the way to stop it is to ask the agent. A run executes a program that the agent wrote to coordinate many agents. You can see what a new run is called, how it is described, and which named stages (phases) it has from an event sent as it begins: `workflow_run.created`.